A department head skimming a long session transcript wants to spot the moment the target of the work moved. In `/math-proof:siege` (math-proof plugin), the judge sub-agent ends each plan step by rewriting `DIR/notes.md` and replying in under 150 words: concluded or not, how many query files and how many are attempt queries, and the target in one sentence. If it replaced, raised or came back to a goal, it adds one sentence, not counted in the 150 words, beginning "Goal change:". That sentence says which change, the old and new goal, and any proved result with its ledger entry number and how many verify queries have certified it. A raise also names by full path the answer files holding the proof:

```
Goal change: raised — entry N, proved in DIR/roundK_qJ.answer.md (certified by M verify queries so far), is …; the goal is now …
```